**Don't remove memory stores after a self-hosted 400**

A developer attaches a memory store and a GitHub repository to a Claude Managed Agents (beta) session on a self-hosted environment, and the API rejects it. The repository is the cause: `github_repository` and `file` resources are refused there, whereas `memory_store` is accepted. The response doesn't point to the culprit, because it refers only to `resources` generally. The 400 error reads: "Environment env_... is a self-hosted environment. `resources` are not supported with self-hosted environments."